A producer at a small video studio tracks every shoot in Asana and wants to reach those tasks from Claude Code, but she has no wish to hunt for setup instructions. The Asana plugin in the anthropics/claude-plugins-official repository includes a command for this, `/asana-setup`. It walks her through the one-time connection to Asana's V2 MCP server, which has two main parts: creating an Asana OAuth app and running `claude mcp add`.

The command accepts an optional `[client_id]` argument. If she already has her OAuth app's Client ID and passes it after `/asana-setup`, the command directs Claude to put that value into the printed `claude mcp add` command. If she runs `/asana-setup` with no argument, the printed command keeps the `YOUR_CLIENT_ID` placeholder, which she replaces with her own Client ID.